A marketing coordinator tracks campaign requests in Jira Cloud. On Mondays she wants the requests filed over the past week, and for a quarterly review she wants everything filed since a fixed day in June.

Both searches use date values in JQL, Jira's query language. The jira-api skill in claude-tag-plugins shows two styles. Relative date math counts from the present, as in `-1d`, `-1w` or `-4h`. Absolute dates name a moment, written like `2025-06-01` or, with a time and in quotes, `"2025/06/01 14:30"`.

With `PROJ` standing for her project key, the two queries read:

```
project = PROJ AND created >= -1w
project = PROJ AND created >= 2025-06-01
```

The first moves forward each time it runs, and the second keeps its starting point. Other date clauses in the same list include `updated`, `resolved` and `due`.